**`customHeadersHelper` in Claude Code**

`customHeadersHelper` is a Claude Code setting that was added in version 2.1.341, released on December 9, 2026. Its value names a command, and that command adds HTTP headers to the model requests that Claude Code sends. The setting was introduced for gateways that need a short-lived token. Running `claude --version` shows whether an installation is at 2.1.341 or later.